**The root `.claude/skills/` directory in Claude Code**

The `.claude/skills/` folder at the repository root holds skills that load from any starting directory in Claude Code. It is the place for skills that many directories share, with PR conventions and a deploy checklist as typical examples. A developer who launches Claude from `packages/api/` gets them, since skills from every parent up to the root are in scope, and so does one who launches from the root.